A property manager's maintenance-dispatch agent is built on Claude Managed Agents, and its configuration asks for quicker responses. The developer has read that Claude Fable 5.2 offers the same speed option and plans to carry the setting over untouched.

The setting is `speed: "fast"`, which turns on fast mode, and in Claude Managed Agents it sits in the agent's `model` object. It should be removed when the agent moves to `claude-fable-5-2`. Claude Fable 5.2's fast mode support on the Claude API applies to Messages API requests, which is a different case from an agent on Claude Managed Agents.

The same edit is a good moment to look for an advisor. If the agent has one, its `model` is a second model name to update, to either `claude-fable-5-2` or `claude-mythos-5-2`.